Conference organizers upload speakers' slide decks as PDFs, and a Python service asks Claude Opus 5.6 to summarize each one. The developer has been judging deck size by megabytes on disk and wants a figure in the unit that Claude actually uses.

Token counting on the Claude API gives that figure before any message is created. The service reads the file, encodes it as base64, and passes it to `client.messages.count_tokens` in a `document` block beside the instruction:

```python
import base64
import anthropic

client = anthropic.Anthropic()

with open("/path/to/slides.pdf", "rb") as pdf_file:
    pdf_base64 = base64.standard_b64encode(pdf_file.read()).decode("utf-8")

response = client.messages.count_tokens(
    model="claude-opus-5-6",
    messages=[
        {
            "role": "user",
            "content": [
                {
                    "type": "document",
                    "source": {
                        "type": "base64",
                        "media_type": "application/pdf",
                        "data": pdf_base64,
                    },
                },
                {"type": "text", "text": "Please summarize this document."},
            ],
        }
    ],
)

print(response.json())
```

The printed JSON contains `input_tokens`, an estimate that may differ by a small amount from actual usage. Base64 is required for counting, because this endpoint rejects `url` and `file` document sources. The PDF must meet the same requirements as on the Messages API.